Storage and rotation of `ANTHROPIC_ENVIRONMENT_KEY` are tasks for the developer who self-hosts sandboxes for Claude Managed Agents (beta). This environment service key lets a worker poll the environment's work queue and submit results to sessions. Keep it in a secrets manager. Environment files and sandbox images are the wrong places for it. If you suspect the key has been exposed, rotate it immediately.